**`self_hosted_sandbox/` in `mongodb_on_cma`**

`self_hosted_sandbox/` is a directory in the `mongodb_on_cma` package of Anthropic's claude-cookbooks repository. It is the Docker image for Path B of the MongoDB cookbook for Claude Managed Agents. Path B is a self-hosted sandbox with `pymongo` inside it: the agent queries MongoDB from `bash`, and the MongoDB credential `MONGO_URI` is an ordinary container environment variable. Unlike its neighbours such as `config.py` and `tools.py`, the directory is not a Python module, and nothing imports it.